A K-12 teacher who wants AI to help produce differentiated instructional materials needs two abilities: steering the AI toward the right material, and checking whether the result is accurate, pitched at the right reading level and aligned to learning objectives. Claude Academy calls the steering skill Description and the checking skill Discernment. Both are taught in the lesson "Creating high quality AI outputs in your teaching practice," which belongs to the course "AI Fluency for K-12 Educators."